# Recipe: load and unload plugin tools in a long session

**Goal.** An assistant on the Claude Messages API gains an `index_repository` tool partway through a session and loses it later. Indexing takes minutes, so its calls use async tools: an immediate result with `status: "running"`, then a late result with the outcome. The session compacts at a token threshold with the `compact_20260112` edit.

1. **Declare the wait tool on the first request.** Claude uses it to wait for results. Adding it afterward changes `tools` and invalidates the prompt cache.
2. **Define the plugin with a `tool_addition` block.** A custom tool defined this way can have async calls.
3. **Withdraw it with a `tool_removal` block when it's no longer wanted.** An outstanding call still accepts late results.
4. **Leave the wait tool available.** If a request has a running or late result and the wait tool isn't available after the last message, the request fails with a 400 error.
5. **Inspect each `compaction` block before trimming.** When the indexing call's latest result before the block has `status: "running"`, keep the earlier messages, including after the call ends. The call then takes later results normally, summary or not. Trimming those messages makes a request with a later result of that call return a 400 error.
6. **Skip blocks without a summary.** With `content` set to `null`, the block is ignored by the API and nothing is compacted, so the originals stay.
7. **Trim at a clean block.** Once a later block has a summary and no call was running at it, all earlier messages can go.

**Watch step 7.** Dropping those messages undoes every `tool_addition` and `tool_removal` block among them, so compare the resulting toolset with the one you intend.